**Needs that call for traceable answers**

Some applications have users who must check accuracy or who may want to open the original material themselves. Others handle important or sensitive documents, or depend on openness about the origin of answers to earn trust. In any of these four cases, a developer giving documents to Claude, including on Google Cloud's Vertex AI, should treat the citations feature as essential.